**Q: If a document is embedded as Base64 in a deployment's initial message, how do I tell what file type it is from the Terraform data?**

Read `media_type`. In the `anthropic_beta_deployments` data source of the Anthropic Terraform provider, the Base64 form of a user-message document is found at `items.initial_events.user_message.content.document.source.base64`, and it has two read-only string attributes. The `data` attribute holds the Base64-encoded document data, and `media_type` holds the MIME type of the document, for example "application/pdf".

```
items.initial_events.user_message.content.document.source.base64.data
items.initial_events.user_message.content.document.source.base64.media_type
```

Among the four document source variants (`base64`, `file`, `text` and `url`), `base64` is the only one with a `media_type` attribute.